Before each deployment task, Greg types a reminder to Claude that the terminal points at production. He wants that warning delivered automatically, along with an approval and a small correction to the call.

One Claude Code `PreToolUse` hook response can carry all of it. The hook runs before a tool call and returns JSON in this shape:

```json
{
  "hookSpecificOutput": {
    "hookEventName": "PreToolUse",
    "permissionDecision": "allow",
    "permissionDecisionReason": "My reason here",
    "updatedInput": {
      "field_to_modify": "new value"
    },
    "additionalContext": "Current environment: production. Proceed with caution."
  }
}
```

The `additionalContext` string replaces Greg's manual reminder, because it is added to Claude's context alongside the tool result. The `permissionDecisionReason` field would not serve that purpose here, since with `"allow"` it is written to the debug log only. The `updatedInput` object replaces the tool's entire input, so his real version must include unchanged fields as well as the modified one.